**`upstream.allowed_ips` and `networkPolicy.egress.mcpServers`: defaults that vanish**

`upstream.allowed_ips` and `networkPolicy.egress.mcpServers` both lose their default once filled in a Claude Enterprise MCP tunnel. The first replaces the RFC 1918 private ranges that the proxy allows by default. For an OAuth authorization server outside the allowed ranges, add the narrowest range covering it, plus the ranges your other servers use. The second, a top-level value, needs the authorization server when the Helm chart's egress policy is on. Its first entry ends the rule allowing all pods in the release's namespace, so add your other servers if the list was empty.